A data analyst running a Python script wants a console trail of which of her functions Claude invoked and with what arguments, followed by the answer.

The Python Claude Agent SDK exposes this through message classes imported from `claude_agent_sdk`. An `AssistantMessage` holds the turn's blocks in `message.content`, and each `ToolUseBlock` among them is a tool call with `block.name` and `block.input`. The final answer is `message.result` on a `ResultMessage` whose `subtype` is `"success"`.

```python
from claude_agent_sdk import query, AssistantMessage, ResultMessage, ToolUseBlock

async for message in query(prompt=prompt, options=options):
    if isinstance(message, AssistantMessage):
        for block in message.content:
            if isinstance(block, ToolUseBlock):
                print(f"[tool call] {block.name}({block.input})")
    elif isinstance(message, ResultMessage) and message.subtype == "success":
        print(f"Q: {prompt}\nA: {message.result}\n")
```

The loop sits inside an async function, and `options` is her `ClaudeAgentOptions`. Only successful results are printed, and a single-shot `query()` raises after an error result, so she adds `try`/`except`.